**Do I need a model allowlist before sending Skills?**

*My router picks a Claude model per request. Should it check that the chosen model supports Agent Skills first?*

A model check isn't needed. Agent Skills, the reusable bundles of instructions and resources that Claude loads on demand, are available on every Claude model. Whether the router lands on `claude-sonnet-4-6`, `claude-haiku-5-5` or `claude-opus-5-6`, the feature is there.

What does vary is the platform and the request. On Microsoft Foundry, Skills work on Hosted on Anthropic deployments only. On the Messages API, each request has to list its Skills in `container.skills` and include the code execution tool, whichever model you pick.